Plugins from Anthropic's anthropics/knowledge-work-plugins repository activate automatically once they are installed. Their skills, the domain knowledge that Claude draws on, fire when relevant. Their slash commands become available in the session, for example `/sales:call-prep` from the sales plugin and `/data:write-query` from the data plugin.